The `diagnostics` response field belongs to cache diagnostics on the Claude API. Since September 23, 2026, every response from `POST /v1/messages` includes it. When the request carried no `diagnostics` object, the field looks like this:

```json
"diagnostics": null
```

The rule arrived in two steps. On September 18, 2026, it took effect for requests that sent the `cache-diagnosis-2026-04-07` beta header, whose responses had previously left the field out when the request had no `diagnostics` object.